**Why self-hosted runner log scripts may need an update**

Any script matching `retryable=false:` or `retryable=true:` in self-hosted runner orchestrator logs has to be updated for Claude Code 2.1.318, because `reason=…` now comes after `retryable=…` as the last field of the `nack session=…` line. Another line changed too, gaining `reason=…` after `jti=…` and moving from debug-only stderr output to stdout at all log levels. That line is `ok session=…`.